Nine routes answer to `sessions.get`, a Google Cloud IAM permission on Claude Models on Google Cloud (Anthropic managed):

```
GET /v1/sessions/{session_id}
GET /v1/sessions/{session_id}/events
GET /v1/sessions/{session_id}/events/stream
GET /v1/sessions/{session_id}/resources
GET /v1/sessions/{session_id}/resources/{resource_id}
GET /v1/sessions/{session_id}/threads
GET /v1/sessions/{session_id}/threads/{thread_id}
GET /v1/sessions/{session_id}/threads/{thread_id}/events
GET /v1/sessions/{session_id}/threads/{thread_id}/stream
```

They return the session, its event history and event stream, its resources and its threads. Since the predefined role `roles/claude.viewer` holds `sessions.get`, anyone granted that role can read the full event history of every session.